**Troubleshooting: platform problems after updating Claude Code to 2.1.339**

These entries cover changes in Claude Code 2.1.339 (December 7, 2026). Run `claude --version` first to confirm what is installed.

**Claude Code does not start on Linux.** The release changed what Claude Code needs to start. It may fail under any of three conditions: the system uses `vm.overcommit_memory=2`, `ulimit -d` is at one of some values under 7 GB, or the x64 build runs under Rosetta with its cache on. Check each one.

**The stack limit is low on Linux or macOS.** Binaries for every platform became compiled ahead of time in this version, and on Linux and macOS they need a stack limit of at least 540 KB.

**`BUN_INSPECT` or `BUN_OPTIONS` has no effect.** This is expected on every platform. The ahead-of-time binaries ignore `BUN_INSPECT` and most `BUN_OPTIONS` flags.

**Computer use is unavailable on a Mac, or refuses one app.** Computer use began requiring macOS 14 or later. It also began refusing any app on the Claude desktop app's denied apps list, so look for the app there.

**A hook or permission rule that names a temp path misbehaves on Windows.** Where `%TEMP%` has a short (8.3) name, Claude Code switched its temp paths to long names. Add the long path to hooks and rules that name the short one.

**A response is cut off by a server error on Vertex or Foundry.** Recovery improved here: `claude -p` runs and subagents began waiting between retries and retrying up to the retry limit.